Noura's team at an insurance software vendor reaches Claude through Claude Platform on AWS. She found a memory-editing command aimed at `api.anthropic.com` with an API key and needs the form that uses AWS credentials.

On Claude Platform on AWS, the beta Update a Memory request goes to a regional `aws-external-anthropic` host. Curl signs it with `--aws-sigv4` and takes the access key pair through `--user`:

```bash
curl https://aws-external-anthropic.$AWS_REGION.api.aws/v1/memory_stores/$MEMORY_STORE_ID/memories/$MEMORY_ID \
    -H 'Content-Type: application/json' \
    -H 'anthropic-version: 2026-10-21' \
    -H 'anthropic-beta: agent-memory-2026-07-22' \
    --aws-sigv4 "aws:amz:$AWS_REGION:aws-external-anthropic" \
    --user "$AWS_ACCESS_KEY_ID:$AWS_SECRET_ACCESS_KEY" \
    -H "x-amz-security-token: $AWS_SESSION_TOKEN" \
    -H "anthropic-workspace-id: $ANTHROPIC_AWS_WORKSPACE_ID" \
    -d '{}'
```

The region appears twice, in the host name and in the signing string. This call also carries the session token in `x-amz-security-token` and the workspace in `anthropic-workspace-id`. Noura replaces `{}` with her new `content` or `path`.